**Comparing three ways to look something up in Claude Academy**

Claude Academy content can be found by typing a search, by asking Claude, or through an AI client. All three can use semantic search, which ranks pages by meaning and sends the text to Google Cloud, one of Anthropic's service providers. The condition under which that happens differs.

| Route | When the text goes to Google Cloud |
|---|---|
| Typing in the search box | It goes when the line "Search finds the most relevant pages for what you're looking for" is showing under the box. |
| Asking Claude, from the search box or the Ask Claude button in the corner of the page | It goes if semantic search is available for your organization. |
| An AI client calling the `search_academy` MCP tool | It goes wherever the tool ranks by meaning, whatever your organization. |

Consider a learner who is signed in with an organization for which semantic search isn't available. In the browser she sees no line under the search box, her results come from keyword matching, and her text isn't sent to the search service or to Google Cloud. If she then has an AI client search with `search_academy`, her organization makes no difference. The MCP server is unauthenticated, so a search that the tool ranks by meaning does reach Google Cloud.

To see which service providers Anthropic uses, visit trust.anthropic.com/subprocessors.